# Worked example: seeing and shortening a slow agent team

A developer runs a team of Claude agents that drafts course material, and the runs take too long. She works through three Claude Cookbook recipes in turn.

First she wants to see the team in motion. Her team runs on Claude Managed Agents, so she follows "Multiagent: watch a curriculum team work in real time" (July 2026) and streams the coordinator and its subagents live, with event deltas arriving per thread. The recipe gives her three more tools: `initial_events` for seeding the session, a model effort setting for each agent, and agent updates that skip the version round trip.

Next she wants a record to inspect afterward. Her application uses the Anthropic Python SDK, which, according to an October 2026 recipe, emits OpenTelemetry spans (timed records of operations) for Managed Agents sessions. It does the same for Messages API requests, streams and tool-runner loops. She exports the spans to an OTLP backend. To get the Claude API's own server-side spans into the same trace, she adds a Console destination.

Her last question is how to make elapsed time matter to the agents themselves. "Multi-agent teams under latency pressure and budgets" (September 2026) is starter code for a lead-and-helpers team in which the agents share a wall-clock. It presents two options:

- a time-matters sentence
- a latency budget written on the clock line

She reads that starter code as a reference for both options and plans one trial run with each.